**`CACHE_MAX_AGE` in a caching Claude Code status line script**

`CACHE_MAX_AGE` is a variable defined inside Claude Code's git-caching status line example, and it holds the number of seconds that cached git data stays valid. The Bash, Python and Node.js versions all set it to 5. The status line is the bar at the bottom of Claude Code that shows a script's output. The script runs git commands only if the cache file doesn't exist or its age exceeds `CACHE_MAX_AGE`. In every other case it takes the values already stored in the file. In Bash:

```bash
CACHE_MAX_AGE=5  # seconds
```